# Tool use in the Messages API: five refinements, February to June 2025

Tool use is the pattern in which Claude emits a `tool_use` block to call a tool and receives the outcome in a `tool_result` block. During the first half of 2025, Anthropic adjusted this pattern in three respects: efficiency, control, and delivery.

Efficiency came first. A token-efficient tool use implementation, released on February 24, 2025, improved overall performance when tools were used with Claude. A later change targeted mistakes. On May 22, 2025, the default of the `top_p` nucleus sampling parameter moved from 0.999 to 0.99 across all models, to decrease tool errors and increase answer quality. Developers who wanted the earlier behavior could set `top_p` to 0.999.

Control improved on February 27, 2025 through two related changes. The `tool_choice` parameter gained a `none` option, which prevented Claude from calling any tools. The requirement to supply `tools` was also dropped for requests containing `tool_use` and `tool_result` blocks. The two serve different cases. An application that wants a closing summary with no further calls can choose `none`. An application that replays an old conversation containing tool blocks can send it without providing any `tools`.

Delivery changed last. Fine-grained tool streaming launched in beta on June 11, 2025 and was enabled by the beta header `fine-grained-tool-streaming-2025-05-14`. With it, Claude streamed tool use parameters without buffering them and without JSON validation. An application using the feature therefore received parameters that had not been checked as JSON.